**Choosing between the tool runner and my own loop for an agent that uses thinking. Who is responsible for the thinking blocks in each case?**

With the tool runner, the runner is responsible: it sends the `thinking` and `redacted_thinking` blocks back to the Claude API for you when tool results are returned. With a loop you write yourself, the job is yours. Each time you return a tool result, include the complete assistant message, with every `thinking` and `redacted_thinking` block in the order Claude produced them. The reason is that a tool result doesn't begin a new response. Claude is carrying on with the same one, and it needs the reasoning that led it to call the tool. In a custom loop, editing, reordering, or dropping some blocks of a run returns a 400 error.